`AWS_PROFILE` loses precedence in a shell once credentials have been exported into it for Claude Managed Agents on Amazon Bedrock (beta) with this AWS CLI version 2 command, where `my-profile` is your profile's name:

```bash
eval "$(aws configure export-credentials --profile my-profile --format env)"
```

From then on, the exported credentials take priority in that shell. They are also temporary. After they expire, two actions are needed: run the command again, and restart the program that uses the SDK client.